`.claude/ralph-loop.local.md` is the state file of the ralph-loop Claude Code plugin. Its YAML frontmatter has four fields: `iteration`, `max_iterations`, `completion_promise` and `started_at`. Its markdown body is the prompt that the plugin feeds back to Claude on each pass of the loop. The plugin-dev toolkit shows this sample:

```markdown
---
iteration: 1
max_iterations: 10
completion_promise: "All tests passing and build successful"
started_at: "2025-01-15T14:30:00Z"
---

Fix all the linting errors in the project.
Make sure tests pass after each fix.
Document any changes needed in CLAUDE.md.
```